# Guide: configuring `build_server` for your own backend

The merchant-mcp-server in anthropics/commerce-agents serves a mock merchant until a developer supplies a real `MerchantBackend`, the object that reaches the merchant's systems. The substitution takes three lines:

```python
from merchant_mcp_server import build_server

server = build_server(backend=MyMerchantBackend(), memory_store=MyMemoryStore())
server.run(transport="streamable-http")
```

Beyond the backend and memory store, `build_server` accepts a `MerchantAgentConfig` and a `memory_write_filter`. Passing a config involves two choices, because the server uses that config exactly as given.

**Which guardrail limits should the config carry?** Use the limits that the backend stages under. Guardrails are checked twice on this server: once at staging time, in `ChangeLedger` from `merchant_agent.changes`, and again in `check_apply_change` from `merchant_agent.gates`. Apply re-checks against the limits in the config, so the two sets should be the same.

**What should `require_host_approval` be?** Set it to `False`. On the Managed Agents path, approval of a live write comes from the platform's `always_ask` prompt on the `apply_change` tool. The server's `default_config` already sets `require_host_approval=False` for that reason. A custom config does not inherit the setting, so it must include `require_host_approval=False` as well. When it does not, every apply is held, and the server prints a notice at startup.

For the full list of what `merchant_agent.executor` enforces on tool calls, the repository provides `docs/safety.md`.